**Chunking well-structured internal documents**

Internal documents with a dependable structure give a Retrieval Augmented Generation (RAG) builder an option that can outperform splitting by characters or by sentences. Dividing each document along its own sections, marked by headers, yields excellent chunks, on the condition that the structure is really there. Claude Academy's "Claude with Amazon Bedrock" course refers to this option as section-based chunking.